**Q: I'm new to this. Our team has a Claude Console organization, and I'd like to cap one workspace per week through the API. Is that possible, and do I need special permission?**

A weekly cap isn't available there, and you do need to be granted access. In a Claude Console organization, the `organization` and `workspace` spend limits are monthly, and they always carry an amount, so the `null` no-limit value isn't used for them.

Setting these limits with the Claude API's Set Spend Limit method (`POST /v1/organizations/spend_limits`, a beta organization endpoint) is in an early access preview. To request access, contact your Anthropic account team. Once you have it, you can set a monthly cap on that workspace or on the whole organization.